Gareth, a researcher, wants to start a small plugin of his own for lab notebook tasks. He runs `claude plugin init` and Claude Code stops with:

```text
Plugins from ~/.claude/skills/ are blocked by your organization's managed settings
```

`claude plugin enable` can stop with the same line. In managed settings, the source called `skills-dir` stands for plugins that Claude Code loads from the user's `~/.claude/skills/` directory, and the message names `strictKnownMarketplaces or blockedMarketplaces` as the cause.

The change is the administrator's to make. They either add this entry to the `strictKnownMarketplaces` allowlist or remove it from the `blockedMarketplaces` blocklist:

```json
{"source":"skills-dir"}
```

Gareth forwards the message and asks for the change it describes.